Ravi supports a small accounting office and asks Claude, in a Claude Code cloud session, to drop a script into a folder on one of the office's Windows PCs. The write does not go through. The message names a computer and includes:

```
does not let a cloud session write into a folder that Windows or PowerShell runs code from
```

The destination is the issue: a cloud session is not allowed to write into a folder from which Windows or PowerShell runs code on that computer. For this Claude Code message, the recovery step is manual. The user makes the change themselves, on the computer that the message names. Ravi notes which PC the message identifies, goes to that machine, and puts the script in the folder himself.